Some Claude users may be asked to sign in again the moment an admin sets a maximum session length, because any existing session older than the chosen duration expires immediately. Sessions that have not reached that age stay within the limit as well, expiring no later than the selected duration, at which point their users are sent to sign in. This is the effect of enabling Shortened session length in an Enterprise organization or a Console account.